**Changing a mid-conversation system message: append, don't edit**

A mid-conversation system message (`role: "system"` inside `messages` in the Claude Messages API) should stay as sent. To change its instruction, append a new system message. Editing or removing the earlier one invalidates the prompt cache from that point forward. On models with preserved thinking, it also invalidates every later thinking block, and the request can get a 400 error. Guidance for one turn only should be sent from the start as a turn-scoped system message (`clear_at: "next_user_message"`, in beta) and then left in place.